`billing_policy`, set with `bill_to: "user_profile"`, is one part of a guard for Linked billing (Claude Platform OAuth, beta). The guard is for a process where `ANTHROPIC_API_KEY` might be set and could be sent in place of a customer's OAuth access token. Each request from that process also needs the `anthropic-user-profile-id` header and the `user-profiles-billing-2026-10-01` beta header. With the guard in place, a request that leaves with the key either fails or bills the customer that the header names.